Picture two workspaces and one bucket: the first has been writing to it already, and you have just pointed the second at it. New objects there can't show that the second workspace's change is live. Under Enterprise Frontier Safeguards (EFS, beta), which can keep Sealed Safety Data in a customer-owned bucket, the step to take is asking your Anthropic account team, and real traffic to the second workspace should wait until you have asked.